Talking to your Anthropic account team comes before any user profile ID is sent for one group of Claude in Microsoft Foundry users. The documented steps for attributing requests to end customers on Foundry apply to deployments hosted on Anthropic, so they shouldn't be assumed to carry over. The group that must check with the team first is anyone whose deployment is hosted on Azure.